**Q: I ran `/effort auto` in Claude Code expecting a full reset, but my other models still have their old effort levels. Bug?**

That's how the command works. `/effort auto` clears the saved level for one model only, the one you're using when you run it. Claude Code keeps saved levels in the `modelSettings` key, one entry per model, and the command leaves the other entries alone. Any top-level `effortLevel` in your settings also stays in place.

To change or remove a level you saved for a different model, edit that model's entry under `modelSettings` in your settings file. Entries are written under canonical model names, so a level saved for Opus 5.5 appears under `claude-opus-5-5`.